**Replacing the `tools` parameter on a running tool runner**

By default, the Anthropic TypeScript SDK's beta tool runner keeps its conversation in a message thread, and `tools` can't change during such a run. Only a runner built with `thread: false` permits it. Even then the prompt cache is missed, and additions or removals made through `addTools()` and `removeTools()` (beta `inline-tools-2026-09-15`) remain in force. The method that performs this replacement is `BetaToolRunner.setMessagesParams()`.

```ts
// works only with thread: false
runner.setMessagesParams({
  ...runner.params,
  tools: [readFileTool],
});
```